Configuring a library or service to expect RS256 won't make Anthropic issue RS256 ID tokens for Sign in with Claude (beta). Such a setting affects acceptance on the app's side and nothing more. To change the algorithm that actually signs the tokens, switch the app's **ID token signing algorithm** in the Claude Console.